**Q: Which databases does the clinical-trial-protocol skill check for a biologic, and what is it looking for?**

Biologics go through the BLA (Biologics License Application) research track, where the skill tells Claude to query the Purple Book, which covers biologics and biosimilars, and CBER guidance for the biologic class. From approved biologics, Claude extracts similar products in the therapeutic class and the approaches used to assess immunogenicity. It also gathers considerations about manufacturing and CMC (chemistry, manufacturing and controls) complexity. Biosimilar development pathways are included only if a reference product exists. The skill is part of Anthropic's anthropics/healthcare repository on GitHub.